For its adoption reports, a university's IT office would like to chart ten years of Claude administrative events, querying the live feed whenever a report is due. That plan breaks partway through the decade.

Records in the Activity Feed, the event history served by Claude Platform's Compliance API, are retained for 6 years, and Anthropic controls that period. Any horizon that reaches further back, such as a legal hold or audit window longer than 6 years, calls for a copy the organization owns. The office should export each Activity Feed page to its own archive at the moment its pipeline ingests the page.

The same step applies to local session transcripts, which come from sessions on users' machines: when the horizon for them exceeds 6 years, they go into the archive during ingestion too. For reports within the retained period, direct API retrieval is enough.